**Q: If Claude reviews my AI-generated code for security holes before I ship, I can skip scanners and human review, right?**

That goes further than Anthropic's own guidance. "The Founder's Playbook: Building an AI-Native Startup" says Claude can do a useful first-pass security review of AI-generated code and will catch a meaningful fraction of common vulnerabilities, and it calls the review a good habit to build into the loop before shipping. The guide then warns that this review is not a substitute for security tooling or, at higher stakes, a human reviewer. Founders who treat it as a substitute, it says, "are the ones who end up in the breach stories."